**Does Anthropic have a course on getting Claude to use tools? Where would I find it?**

Yes. Anthropic publishes a tool use tutorial in the `tool_use` folder of its anthropics/courses repository on GitHub. The course consists of six lessons. Anthropic calls it a "comprehensive tool use tutorial" and says that across those lessons you will learn everything you need to know to implement tool use successfully in your workflows with Claude. It is the fifth of five courses in the repository, and Anthropic's suggested order places it last, after Anthropic API fundamentals, the Prompt engineering interactive tutorial, Real world prompting and Prompt evaluations.